**Shopping and merchant presentation compared in commerce-agents**

The repository anthropics/commerce-agents contains two roles, a shopping agent and a merchant agent. Both fill their UI components through enrich hooks, which join facts on the server, but they read different state.

| | Shopping | Merchant |
|---|---|---|
| Data joined from | `ShoppingSessionState.seen_products`, the cart, or an order read | `MerchantSessionState.latest_snapshot`, `seen_series`, `seen_campaigns`, `seen_analyses`, `seen_listings`, `seen_changes` |
| Hook file | `shopping_agent/enrichment.py` | `merchant_agent/enrichment.py` |
| Partial hooks | `partial_products`, `partial_comparison`, `partial_plan`, `partial_guide` | `partial_metrics`, `partial_digest`, `partial_change_preview` |

**Shared behavior.** In either role, ids without provenance are dropped by the enrich hook, which adds a note listing them. A hook left with nothing raises `PresentationRefused`; the result is a held call when the exception names a gate and an error otherwise. The partial hooks, which run while a call's arguments are still streaming, are synchronous in both roles and use session state as their only input. Suggestion chips also follow one rule: only `present_suggestions` carries them, four at most, called alongside the turn's last component in the same round or alone if the turn shows none. Tapping a chip sends it as the next user message.

**Merchant additions.** The hook `enrich_change_preview` performs an extra check on the model's wording, removing text whose currency or weekday disagrees with the change record. The merchant prompt also restricts chips: under host approval, it says that no chip approves or applies.